The `review-responses/` prefix receives the response files that answer Safety Cases, which are Anthropic's investigation requests in Enterprise Frontier Safeguards (beta). The full path depends on the storage provider:

```
Amazon S3:             review-responses/<case_id>.json
Google Cloud Storage:  <organization ID>/review-responses/<case_id>.json
```

Replace `<case_id>` with the Safety Case's `id`, which starts with `rvc_`. The `case_id` field inside the JSON has to carry that identical ID for the file to be valid. The organization ID in the second path is your Anthropic organization ID.